For its most complex natural language needs, the insurance platform Newfront turns to Claude, while picking whichever AI best fits each specific challenge as a general practice. Anthropic's case study traces this arrangement to an early result. Claude performed well on Newfront's set of difficult customer questions about benefits, and that initial success convinced the company to give Claude a wider role across its platform.